**Do I need a second agent object to get a plain, non-parallel follow-up answer in Claude's Python orchestration mode example?**

One `ModeAgent` handles both. `ModeAgent` is the example's agent loop, and it starts with orchestration mode (default fan-out to parallel subagents) switched on. The entry point flips the mode between two turns:

```python
agent = ModeAgent(MODEL)
print(agent.turn(task))
agent.set_mode(False)
print(agent.turn("Briefly summarize what you found above, no fan-out needed."))
```

The first turn runs with the mode on and the second with it off. `set_mode(False)` sends no request itself. The exit notice goes out as a mid-conversation system message after the next user message, so check that your model and platform support those messages. The agent's bash tool runs unsandboxed on your machine, so use an environment you are comfortable exposing.